How does one Claude model perform relative to another? That question arises naturally during a migration, for example when a developer on an earlier Claude version is weighing an upgrade and wants comparative performance information. For that need, Anthropic directs people who are migrating to a specific place in the Claude Platform documentation: performance comparisons are in the Models overview.